**Q: A file transfer between Claude Code and my connector failed, and my MCP server logs look clean. Surely Claude reports back when it rejects something I sent?**

It doesn't. Your server isn't told when Claude refuses its response, so clean logs don't show that the transfer succeeded. Start with the tool result in Claude Code, because it can say why the transfer failed.

If the result gives no reason, check which requests reached your MCP server and which reached your storage. That narrows the cause. For an upload, see whether the server got the first call, whether storage got the file, and whether the server got the second call. For a download, see whether storage received a `GET` for the file.